An insurance company's finance director is about to run a trial of an AI assistant and fears that his spreadsheet-bound staff will ignore it. He looks for numbers from another large firm's trial.

Bain & Company's rollout of Claude offers two figures, reported when Bain and Anthropic announced their partnership on August 25, 2026. In the pilot phase alone, more than 7,000 Bain employees were actively working with Claude within a few weeks of getting access. And more than two-thirds of pilot participants adopted Claude for Excel, the figure closest to his spreadsheet concern. Bain's rollout, which reached all 19,000 employees, paired access with enablement and governance, including onboarding materials, trainings, webinars and expert support.